**Q: Odd one. I picked "Yes, and don't ask again" at a permission prompt in Claude Code, the rule got saved, but my `ConfigChange` hook never ran. Is the hook broken?**

That is expected behavior. `ConfigChange` hooks run when a configuration file changes during a session, but rules and settings that you save with **Yes, and don't ask again**, `/permissions`, or `/model` take effect in the session you saved them from without running those hooks.

The exemption covers only the originating session. If you have a second Claude Code session open that loads the same file, the `ConfigChange` hooks do run in that second session. A hook's log can therefore include such a change or miss it, depending on whether another session loading that file was open.